**Q: I gather the machine list goes to Claude for Manufacturing as its own file and doesn't need to run every night. Have I got that right?**

Yes. Alongside the maintenance work order export, the spec in Anthropic's Claude for Manufacturing plugin asks IT for an asset register as a second file, and says weekly is enough. The file name pattern is:

```
cmms_assets_<YYYY-MM-DD>.csv
```

Its columns are `asset_id`, `asset_name`, `work_center`, `cell`, `make`, `model` and `install_date`. The work order file, `cmms_maintenance_<YYYY-MM-DD>.csv`, is the one specified as nightly or on whatever cadence the MES files use. The prefix refers to the CMMS, the plant's maintenance system.